# Code Review: Moving a Claude Desktop Managed Configuration off the Salesforce Beta

An admin who deploys Claude Desktop with MDM submitted this `managedMcpServers` entry to replace the organization's Salesforce beta setup:

```json
{
  "name": "salesforce-new",
  "transport": "http",
  "url": "https://api.salesforce.com/platform/mcp/v1/platform/headless",
  "oauth": {
    "clientId": "BETA_CONSUMER_KEY",
    "authorizationServer": ["https://login.salesforce.com"],
    "callbackHost": "localhost"
  }
}
```

**URL: approved.** The previous address ended in `headless-360`, which is the mark of Salesforce's beta server. The address above is the current one for a production org.

**Name: change it to `salesforce`.** The Salesforce plugin defines an MCP server with that name, and Claude Desktop matches the managed entry to that server by name.

**Client ID: replace it.** The migration includes registering Claude Desktop again in Salesforce's Headless Toolkit App, which issues a new Consumer Key. That key goes in `clientId`.

The corrected entry:

```json
{
  "name": "salesforce",
  "transport": "http",
  "url": "https://api.salesforce.com/platform/mcp/v1/platform/headless",
  "oauth": {
    "clientId": "YOUR_CONSUMER_KEY",
    "authorizationServer": ["https://login.salesforce.com"],
    "callbackHost": "localhost"
  }
}
```

**Missing: the marketplace.** The change touched only the server. The Salesforce entry in `allowedPluginMarketplaces`, which tells Claude Desktop where to fetch the plugin, has to move to its current values too:

```json
{
  "source": "github",
  "repo": "salesforce/salesforce-skills",
  "ref": "claude-prod-ga"
}
```

**Missing: group copies.** Any copy of the marketplace entry or the server entry in a group's permission policy needs the same edit. A copied server URL that still ends in `headless-360` is a leftover from the beta.